**Getting Claude to try unlisted hosts in the sandbox**

So that Claude would try a request rather than assume an unlisted host is blocked, Claude Code removed the list of allowed network hosts from one of its tool prompts. Because the request is attempted, the user has the chance to approve the new host. The prompt in question is that of the sandboxed Bash tool, changed in Claude Code 2.1.243.